**I built token refresh from Anthropic's general OAuth reference and planned to call the same function for Claude logins. Any reason not to?**

There is one. The refresh rules in the general OAuth endpoints and parameters reference cover billing connections only, and signing in with Claude (beta) replaces them with its own. For sign-in, each refresh replaces the `refresh_token`, and the old one stops working with no grace period.

The reference remains your guide to what sign-in shares with Linked billing: endpoints, client authentication, token requests, lifetimes, and redirect URI rules. Wherever it differs from the sign-in rules, a sign-in request follows the sign-in rules. The billing scopes in that reference are for Linked billing; sign-in has `openid`, `email`, `profile`, and `offline_access`.